**Am I right that the learning goal on a k12-check-for-understanding math check is meant to be just two sentences?**

Yes. In Anthropic's k12-teacher-skills repository, the math reference for the k12-check-for-understanding skill sets the `Learning goal` row at two sentences. That row is the fourth of six in the meta block, the labeled rows that describe the check.

The two sentences have to cover two things. One is what a student who has this understanding can do, scoped to the confirmed focus of the check. The other is how that ability shows up in these particular items. The goal is therefore tied to the 1–3 items Claude actually wrote, while the exact text of the standard appears separately in the `Standard` row.